Seeing all threads of a multiagent Claude Managed Agents session, where one agent delegates work to others, calls for the browser viewer. A terminal shows the primary thread, and that thread does contain the messages passed between the session's agent and its delegates. For the remaining threads as well, add `--web` to `ant beta:sessions connect` in ant CLI 1.32.0 or later:

```bash
ant beta:sessions connect sesn_011CZkZAtmR3yMPDzynEDxu7 --web
```